**Q: I've been buying media for years and I'm cautious about audience tools. How does the Reddit Ads Optimizer plugin for Claude approach subreddit and keyword targeting? Does it scrape Reddit or profile users?**

The relevant skill is reddit-ads-community-targeting, and its marketplace listing says that it works without scraping and without inferring personal traits. Its task is to map three targeting inputs, Reddit communities, interests and keywords, to hypotheses. The result is a set of ideas about targeting rather than a profile of individual people. The skill belongs to the Reddit Ads Optimizer – Automations.app plugin in the Claude marketplace, where it is one of nine read-only skills for Reddit Ads.